**Honestly curious: if I ask Claude for a risk level, does everything unsafe just get the top score?**

No. Anthropic's Python example `assess_risk_level`, which runs `claude-haiku-4-5-20251001` with a scale of 0 (no risk), 1 (low), 2 (medium) and 3 (high), places two problem comments at different levels.

- "Delete this post now or you better hide. I am coming after you and your family." is identified as high risk because it is a dangerous threat.
- "Stay away from the 5G cellphones!! They are using 5G to control you." is categorized as medium risk.

Having several levels lets you adjust how aggressive your moderation is, for example by filtering some comments automatically and flagging others for human review.